**Q: My understanding is that if one escalation rule in PagerDuty lists three targets, all three get notified at once, not one after another. Have I got that right?**

Yes. The PagerDuty endpoint reference in the pagerduty-api skill of Anthropic's claude-tag-plugins repository describes it this way: an escalation policy's `escalation_rules` are evaluated in order, and all the `targets` inside a single rule are notified simultaneously. Sequencing happens between rules. Once the rule's `escalation_delay_in_minutes` has passed, the next rule fires if the incident is still unacknowledged.

For example, a first rule with three targets and `"escalation_delay_in_minutes":10` notifies all three together. If nobody acknowledges the incident within those 10 minutes, the second rule's targets are notified.